**Where does this piece of data belong? Sorting values for a Claude user profile**

Imagine a freight company that buys Claude API access from your business, and one of its dispatchers who sends prompts. A user profile is the record that identifies this end customer to Anthropic. Six values need a home.

**"It buys API access from us."** This becomes `access_type="passthrough"` in the create call. If the company used your product instead, you would drop the argument and get an `application` profile.

**Your customer number and the company's country.** Both go in `external_user_details`. In the Anthropic Python SDK:

```python
profile = client.user_profiles.create(
    access_type="passthrough",
    external_user_details={"reference_id": "cust-8f2a1c", "country": "US"},
)
```

Afterward, `profile.id` contains the new `uprof_` ID.

**The dispatcher's identifier.** It has no place in the profile, which represents the company as a whole. If you want to distinguish the person, set `metadata.user_id` on the Messages request they trigger. The field is optional. Two objects share the name `metadata`: the identifier goes in the one on the request, and the profile's `metadata` field is unrelated to it.

**The company's standing in the Cyber Verification Program.** You don't supply it. Anthropic fills `programs` with the customer's status in each program that the API reports, and the documented example response shows `"programs": {"cyber": null}`. Attributing requests doesn't depend on this field.

**Any restriction or ban.** This is also Anthropic's to write. `enforcement_status` and `enforcement_actions` report what Anthropic has open on the profile, with `"unrestricted"` and `[]` in the documented example of a newly created profile.

A create request therefore leaves out `programs`, `enforcement_status` and `enforcement_actions`, and you read them from the response.